Identifying an author's argument and writing a claim with evidence are examples of the most demanding element in an English language arts standard. When Claude builds the version of a lesson for below-level students, that element is supposed to stay in and be given supports, on the view that it is the part those students most need to meet. This view is stated in `references/ela.md`, the ELA pedagogy file of Anthropic's `k12-lesson-differentiation` skill.